**`-32602` `Can not found tool: ... in this MCP Server`**

Code `-32602` with the message `Can not found tool: ... in this MCP Server` appears in the MCP error reference of the partner-built Zoom plugin. Two causes are listed for it: the tool name is wrong, or the call went to the wrong MCP server surface. The recommended fix is to re-run `tools/list`, the request that discovers the server's tool list, and use the current live tool names for that endpoint.